**Existing clusters may need a change before a new one joins**

Bringing one more cluster into a Claude Enterprise MCP tunnel can touch the clusters you already have. All installs may total no more than three tunnel clients (one for each pod or host), so you pick `gateway.replicaCount` per cluster and apply any altered count where the tunnel already runs. Before that, the new cluster must satisfy the Helm prerequisites, with its IP allowlist entry and outbound connections. After that comes the entire Helm setup, run from a new directory. Together these three steps add a cluster.